**A sentence before the JSON**

A reply that starts with "Here is a JSON dictionary with..." and only then gives the object is not pure JSON, so the object has to be cut out with code before it is parsed. That was the response shown for a plain request for a JSON dict of athletes and their sports, with no special technique applied. The example appeared as Claude's default behavior in "Prompting Claude for 'JSON mode'", a Claude Cookbook recipe from March 3, 2024 whose model is the legacy Claude Haiku 4.5 (`claude-haiku-4-5`).